**Q: I set `CLAUDE_CODE_ENABLE_TELEMETRY` to `1` under `env` in the Enterprise Admin Console's Claude Code JSON, but our collector gets nothing. Isn't that how you start the export?**

Not from the console's JSON, which can't turn OpenTelemetry export on. In the JSON on the **Claude Code** page, `CLAUDE_CODE_ENABLE_TELEMETRY` and the `OTEL_LOG_` variables apply only when the value is `0` or `false`. They can turn OpenTelemetry, or some of its logging, off, so your `1` isn't applied.

To start the export, open the console's **Telemetry & updates** page and fill in **OTLP endpoint**. Claude Code then sends OpenTelemetry data to your collector.